**Q: I resume sessions from an earlier point with `resumeSessionAt`, and I worry about throwing away more history than I meant to. Is there a safety check?**

Use `resumeDropsTurn`. Version 0.3.223 of the Claude Agent SDK for TypeScript added this option to be used together with `resumeSessionAt`. It declares the turn that a truncating resume intends to drop, and the CLI refuses the resume if anything else would be discarded.

In practice, you state which turn you expect to lose. If the session holds other content that the truncation would also remove, the resume does not go ahead. Your application should be ready for that refusal and decide what to do next.